# An Illustrative Session Timeline in the Zoom Video SDK for Web

This imagined sequence shows which event an application built on the Zoom Video SDK for Web would receive at each moment. The order is only an example; the event names and fields follow the events reference in the Zoom plugin for Claude.

**Cloud recording begins.** `recording-change` fires with a `state` of type `RecordingStatus`, here `Recording`, meaning recording is in progress.

**A message reaches the whole group.** `chat-on-message` delivers `id`, `message`, `timestamp` and the boolean `isPrivate`. The `sender` object has `userId`, `name` and an optional `avatar`. Here `receiver` is the string `'everyone'`; its other form is an object with `userId` and `name`.

**Transcription text arrives.** `caption-message` fires with `done` set to false, marking interim text. Alongside `text` come `msgId`, `userId`, `displayName`, `language`, `timestamp` and a `source` of `'caption'` or `'translation'`.

**Final text arrives.** Another `caption-message` has `done` set to true, which marks the text as final.

**A connection worsens.** `network-quality-change` reports a `userId`, a `type` such as `'uplink'` (the alternative is `'downlink'`) and a `level` of 1, which is bad. The scale runs from 0 to 5, with 0 for unknown and 5 for excellent.

**Recording pauses, then ends.** `recording-change` fires with `Paused` and later with `Stopped`.

```typescript
client.on('recording-change', (payload: {
  state: RecordingStatus;
}) => {});
```